To keep a tool's path argument inside an allowed directory, a Python MCP server can resolve the joined path and raise `ValueError` when it falls outside the resolved root:

```python
from pathlib import Path

def safe_join(root: Path, user_path: str) -> Path:
    full = (root / user_path).resolve()
    if not full.is_relative_to(root.resolve()):
        raise ValueError(f"Path escapes root: {user_path}")
    return full
```

In TypeScript the same check uses `node:path`, with `full = resolve(root, userPath)` and `rel = relative(root, full)`, and throws when `rel.startsWith("..") || isAbsolute(rel)`. These two helpers, `safe_join` and `safeJoin`, are given in `local-security.md`, the security reference of the `build-mcpb` skill in Anthropic's `mcp-server-dev` plugin.